**Q: We use Okta. It already supports Workload Authorization Grant, correct? And what does an identity provider even do there?**

It didn't yet as of December 8, 2026: on that date Okta was building support for Workload Authorization Grant (WAG). The identity provider (IdP) that Anthropic named as supporting WAG then was Defakto, an agentic IdP. As for the role, an identity provider in WAG sits between agents and MCP servers. A server can then trust a company's identity provider alone instead of establishing trust with every agent platform separately. Engineers from both Okta and Defakto are among the co-authors of the proposed IETF draft for WAG.